During code review at a job-board startup, a teammate deletes one line from the settings of the agent that categorizes hundreds of postings in bulk. His comment: the behavior is on anyway, so the line is clutter.

He is right about the default. On the Claude Managed Agents (beta) `multiagent_20261001` type, `workflows` is enabled when it is left out at creation, so the agent could still start dynamic workflows, the background runs in which many agents work through a job's pieces in phases. The recommended configuration nevertheless writes the member out, so the line should be restored:

```json
"multiagent": {"type": "multiagent_20261001", "workflows": {"type": "enabled"}}
```

The default also matters in the other direction: dropping the line does not turn workflows off. That takes `"workflows": {"type": "disabled"}`. While they are on, the agent needs a `system` prompt line saying when to start a run, plus a session budget.